The policy-starter skill, which drafts an AI usage policy in Anthropic's ai-governance-legal plugin, hands off to three other skills in the same plugin. Before adoption, `/ai-governance-legal:reg-gap-analysis` tests the draft against a specific regulation or guidance. Once the policy is adopted, `/ai-governance-legal:aia-generation` can be used to produce per-use-case training notes, and `/ai-governance-legal:vendor-ai-review` should be run against the vendors the policy references to check conformance.